**New to AI governance here. What is an AI impact assessment supposed to answer, at least the way Anthropic's legal plugin frames it?**

The `aia-generation` skill in the ai-governance-legal plugin of anthropics/claude-for-legal says an AI impact assessment is "a documented decision, not a form." In its framing, the assessment answers five questions. What does this AI system do? How does it reach its outputs? Who is affected if it is wrong? What is the oversight? And is it okay to deploy? The skill's job is to structure the conversation that answers those questions and then write up the result in the team's own format.